**Q: We pair our main model with an advisor and log the advice it gives. Anything to watch for when the main model becomes Claude Sonnet 5.6?**

Watch for two things. Claude Sonnet 5.6 can reject an advisor, so check whether yours is accepted and replace any that isn't. Also expect the advice to be encrypted, which means your logging code deserves a review before you switch.

This step is part of the Messages API migration to Claude Sonnet 5.6 from Claude Sonnet 5.5, Sonnet 5, Sonnet 4.6, Haiku 5.5, or Haiku 4.5. It doesn't appear on the checklist for code that starts from Claude Sonnet 4.5 or Claude Sonnet 4.